The prefix check runs on every request to Claude Fable 5.2. It fails when two things happen together: the code changes `system`, `tools` or earlier messages in the middle of a conversation, and it then sends thinking blocks back. A request that fails the check receives a 400 error. Teams migrating from Claude Opus 5.5 should test their code for such requests before switching to `claude-fable-5-2`.